Tuesday's export never arrived, and a line lead fears the trend chart will show output crashing to nothing, as though her line had stopped. The Claude for Manufacturing plugin prevents that reading with its "absent is not zero" rule, set out in `absent-is-not-zero.md`, which applies unchanged to live dashboards.

A day whose export did not land is stored in the dashboard's history as:

```
data_complete: false
```

The trend shows a gap for that day and never plots a zero. Individual metrics get the same treatment: one that could not be computed is null in the record and blank in the chart. On her dashboard, Tuesday appears as missing data instead of as a day with no production.